Rosa is training as a bicycle mechanic and has read three written explanations of gear ratios. She can recite them, but she still can't picture how the chainring, the cog and the wheel affect one another while they all turn.

A chat with Claude suits this problem because Claude can build an inline visual, which is a diagram, a chart or something interactive that appears as part of its answer. Claude makes the visual for the specific question asked and weaves it into the explanation around it. This helps most when a concept has moving parts that text can't show.

Rosa could write: "I don't see why a smaller rear cog makes pedaling harder. Help me understand with an interactive visualization." She can then drag things in the visual and click into whatever is still unclear, and Claude builds the next visual in response.